**Preparing a support message about a credit that went wrong**

Every fallback credit case on Claude Platform spans a pair of calls: one that a model refused, and a retry on another model that tried to redeem the token. A developer who writes to support about this beta feature should cover both calls, not just the one that returned the error. What to include is the request ID of the refusal together with the request ID of the retry.